The MindMeister MCP server, the link between an AI assistant and a user's MindMeister mind map workspace, includes five folder tools, each starting with `mm_folders_`:

```
mm_folders_create
mm_folders_delete
mm_folders_list
mm_folders_move
mm_folders_rename
```

Going by their names, they cover making, removing, listing, moving and renaming folders. They are part of the tool set published for the MindMeister plugin in the Claude marketplace.